A desktop support lead at an engineering firm finds that half the workstations run an older Claude Desktop build. To save a week, she considers moving everyone to the Enterprise Admin Console now and patching the app next month.

The update needs to come first. Devices should be on Claude Desktop 5.11492.0 or later before they migrate. Earlier releases migrate fewer items, and updating later brings back few or none of them. With automatic import on, the app migrates users' work only once on each device, the next time it starts after the user signs in to the organization.

In the migration sequence, the update follows importing the configuration and checking the console settings. It comes before removing the managed profile and before asking users to sign in, so she should confirm versions across the fleet first.